Claude Opus 5.6 on Amazon Bedrock can go without an Amazon S3 bucket under one condition: AWS confirms that zero data retention is on for that model. Because the bucket requirement turns on that answer, check how data retention works for Claude Opus 5.6 on Bedrock first, and set up Enterprise Frontier Safeguards (EFS) afterward. EFS is in beta on Bedrock and otherwise goes live only with your own bucket connected. Don't assume the exception covers any other model.